`xhigh` comes with a condition on Claude Fable 5.2: use it where you have measured a gain. It is the effort level one step above the Claude API default of `high`, with effort being the setting for thinking, tool calls, turn time, and tokens. Its intended workload is your hardest long-running coding and agentic work. On Anthropic's internal coding evaluations, `xhigh` lifted scores slightly and consumed many more tokens.